**Our organization has HIPAA readiness enabled. Can we use organization webhook endpoints in the Claude API, and is the feature generally available yet?**

The answer to both is no. Organization webhook endpoints are not available to organizations that have HIPAA readiness enabled, so yours can't use them, including the delete method at `DELETE /v1/organizations/webhooks/{webhook_endpoint_id}`.

As for status, the feature is in beta. Organizations without HIPAA readiness enabled still have two requirements to meet: Anthropic must turn organization webhook endpoints on for that organization, and every delete request must carry the header `anthropic-beta: webhooks-2026-10-07`. Missing either of those two leads to a `404` response.